The `Detail:` line at the end of Claude Code's `Unable to read managed policy settings.` error names the deployed managed settings source and the reason it couldn't be read. When the message doesn't say `Reading them timed out` or `The read did not finish`, that line guides the fix. The machine's administrator either corrects the named problem so the deployed source becomes readable or removes that source. Someone who doesn't administer the machine sends the message to their administrator.